Claude Mythos Preview does not appear on the on-demand compaction model list for Claude Models on Google Cloud (Anthropic managed or Google managed), or for Microsoft Foundry (hosted on Anthropic or hosted on Azure). The Claude API does list it. On-demand compaction is the Messages API beta, enabled with the `compact-2026-09-04` header, in which an application sends the `compaction` parameter and Claude writes a summary of the conversation so far.